A data engineer runs coding work two ways. Overnight she hands off one instruction and lets the job finish alone; during the day she chats back and forth for hours. The daytime sessions cost noticeably more, and she wants an explanation.

According to Anthropic's April 2026 guidance, Claude Opus 4.7 can differ in token usage and behavior between these two modes. The overnight job is a more autonomous, asynchronous coding agent with a single user turn. The daytime chat is an interactive, synchronous coding agent with multiple user turns. In interactive settings, Anthropic says, Opus 4.7 reasons more after user turns. That extra reasoning improves its coherence, instruction following and coding quality over long sessions, but it also tends to use more tokens. Her many daytime messages each come with reasoning afterward, which fits the pattern she observed, while the overnight job has only one user turn.